**Q: My usual trick for ringing the bell or setting a window title is writing an escape sequence to `/dev/tty`. It fails in a Claude Code hook. Why, and what do I do instead?**

Claude Code hooks run without a controlling terminal, so `/dev/tty` is unavailable to them. Return the escape sequence in the `terminalSequence` field of the hook's JSON output, and Claude Code emits it through its own terminal write path. That covers desktop notifications, window titles, and the bell. This output sends a bare BEL:

```json
{ "terminalSequence": "\u0007" }
```

The approach is race-free and works on Windows, which has no `/dev/tty`. Only allowlisted sequences pass (OSC `0`/`1`/`2`/`9`/`99`/`777` and BEL), the session must be interactive with its interface open, and the hook can't run in the background.